**`/status` and the Amazon Bedrock provider**

The `/status` command, run inside Claude Code, confirms which Amazon Bedrock provider a session is using. When Mantle is active, the provider line reads `Amazon Bedrock (Mantle)`. Mantle is the Bedrock endpoint that serves Claude models through the native Anthropic API shape instead of the Invoke API. When the Invoke API and Mantle are both active in the same session, `/status` shows `Amazon Bedrock + Amazon Bedrock (Mantle)`.